`"syncClaudeAiPlugins": false` switches off plugin syncing from your claude.ai account in Claude Code terminal sessions (v2.1.273 or later). Claude Code no longer downloads synced plugins and no longer loads the ones already in `~/.claude/plugins/synced/`. If the value sits in user or managed settings, Claude Code also moves those plugins to `~/.claude/plugins/.trash/`. The key's scope covers user settings (`~/.claude/settings.json`), local settings (`.claude/settings.local.json`), managed settings that your organization deploys, and files passed with `--settings`.

```json
{
  "syncClaudeAiPlugins": false
}
```